# How to send progress updates while an MCP tool waits (MCP Python SDK)

Use this pattern when a single step of your tool runs for several minutes, leaving no natural point between steps at which to report. It keeps Claude Code from reaching its idle timeout, the longest a tool may go without sending a progress update or a result.

1. Define the tool with `async def`, and add a parameter of type `Context`. The SDK fills in its value.
2. Import `asyncio` so that the tool can pause between checks.
3. Start the work, then loop until it is done.
4. On each pass, call `await ctx.report_progress(...)`, the SDK method that sends a progress update. The number must go up every time, and elapsed seconds meet that rule.

In this example, `start_install` and `install_finished` are your own functions, and one 12-minute installation covers all 12 tablets:

```python
import asyncio
from mcp.server.mcpserver import Context

@mcp.tool()
async def install_on_tablets(version: str, ctx: Context) -> str:
    """Install a software version on all 12 tablets."""
    await start_install(version)
    seconds = 0
    while not await install_finished():
        await asyncio.sleep(30)
        seconds += 30
        await ctx.report_progress(seconds)
    return "All 12 tablets have the new version."
```

Pick an interval that keeps Claude Code's timer far from its limit. The default idle timeouts are five minutes over HTTP and 30 minutes over stdio, so a report every 30 seconds is safe on both connections.

One step remains before you ship: give the loop a maximum time to wait. As written, an installation that hangs forever produces updates forever, and Claude Code could keep waiting for hours.

This technique addresses Claude Code only. The Claude app on the web and desktop caps a remote server's tool call at four minutes in total.